The **Verified** label on an MCP connector listing in the Claude directory has no application process. A developer can't apply to have a published connector moved to Verified. Connectors are listed as **Community** by default, and the way a listing becomes Verified is described in Anthropic's "Connector verification" guide, which also covers what both labels mean for people installing a connector.